**The "Disable MCP" pattern in Claude Code**

"Disable MCP" is the Claude Code restriction pattern in which an administrator deploys `managed-mcp.json` with an empty server map:

```json
{
  "mcpServers": {}
}
```

With this file in place, no MCP servers load apart from those that still load under the file's exclusive control. The exceptions include servers provided through the `managedMcpServers` managed setting and in-process servers registered by the app that started the session, such as the VS Code extension's own server.